JSON conversion that shuffles keys can break caching in a Claude tool-use loop. Languages such as Go and Swift randomize key order during that conversion, so the same tool call may be serialized differently each time the conversation is sent back to the Claude API. For prompt caching to work, check that the keys inside each `tool_use` content block keep a stable ordering across requests.